**Q: I believe a repeat part with no model still has to pass Gate 3 when we quote with Claude for Manufacturing. Have I got that right?**

Yes. The plugin's `rfq-to-quote` skill builds an internal model of the customer's part from the drawing and drafts a geometry estimate from that model. Gate 3 of Chain 1 is where the estimator confirms it, and this happens before any hour is derived. According to `approval-gates.md`, a line that has no model, such as a repeat part, passes the same gate on different material: its operation list and its tolerance reading.